An industry analyst writing a briefing needs a launch date and a usage figure for a work management vendor that relaunched around AI agents. For monday.com, the rebuilt agent-first product experience launched in May 2026. A claude.com article dated August 20, 2026 describes it as the most significant change in the company's history: the entire product experience was rebuilt around humans and agents working together. It draws on what the platform already had built in, namely context, workflows, boards, permissions, and governance. As for usage, monday's customers had had more than 5 million interactions with agents on the platform between the launch and the article's publication.